When Claude queries accounts that already exist in Common Room, known as `Organization` records, it is instructed to limit the query to the user's segments by default. Skipping that step is one of the common pitfalls flagged in the Prospector usage guide of the partner-built Common Room plugin in the GitHub repository anthropics/knowledge-work-plugins, which describes the mistake as not scoping to "My Segments".